**Q: For years my extraction trick has been to start the assistant's reply with an opening brace and tweak the sampling settings. Does that carry over from Claude Haiku 4.5 to Claude Haiku 5.5?**

Neither half does. Writing the start of the model's reply yourself is called assistant prefill, and Claude Haiku 5.5 answers it with a 400 error. Non-default sampling parameters also return a 400. Both are breaking changes for code written for Claude Haiku 4.5.

Resetting the sampling parameters to their defaults isn't always enough. On API version `2026-10-21`, Claude Haiku 5.5 rejects any sampling parameter value, default or not. Removing those fields from the request, along with the prefilled assistant turn, avoids both errors.